**Self-hosted sandboxes receive no files from Anthropic**

Self-hosted sandboxes are the Claude Managed Agents (beta) option in which a session's tools run in a sandbox that you launch yourself, for example from a spawn script or an SDK poller. Anthropic doesn't mount files into these sandboxes, and it doesn't mount GitHub repositories into them either. If a session depends on its own dataset or on a particular checkout of a repository, placing that content in the sandbox is your job, a step called staging.